`web_fetch` and `web_search` are the two web tools in the `agent_toolset_20260401` toolset of Claude Managed Agents (beta). Each can be switched off by name while the rest of the toolset stays on. That suits an agent such as a test writer, which must write files and run commands but has no use for the web. The Python SDK `tools` value enables the toolset in `default_config` and disables the two web tools in `configs`:

```python
tools=[{"type": "agent_toolset_20260401",
        "default_config": {"enabled": True, "permission_policy": {"type": "auto"}},
        "configs": [{"name": n, "enabled": False} for n in ("web_fetch", "web_search")]}]
```